A law student who commutes by train starts working through a case summary with Claude on her phone each morning. To carry on at her desk, she has been copying the replies into emails and sending them to herself.

Those emails are unnecessary. For Claude for Education users, all platforms synchronize conversations: the web version at claude.ai, Claude for Desktop on macOS or Windows, and the mobile apps for iOS and Android. A conversation started on one device can be continued on another.

She signs in to the mobile app with the same university account that she uses on the web. The discussion she began on the train is then there when she opens Claude on her laptop, and anything she adds in the afternoon is available on her phone for the ride home.